**Specification: A Monthly Dashboard for a Claude Insurance Support Chatbot**

**Purpose.** The dashboard reports the measurable benchmarks that engineering and the support team agreed on for a chatbot built on Claude.

**Layout.** The upper panel shows business impact through four metrics. The lower panel shows task performance through seven: query comprehension accuracy, response relevance, response accuracy, citation provision relevance, topic adherence, content generation effectiveness and escalation efficiency.

**Upper panel.**

| Tile | What it measures | Goal |
|---|---|---|
| Sentiment maintenance | Sentiment-analysis readings at the beginning and end of each conversation | Maintained or improved in 90 percent of interactions |
| Customer satisfaction score (CSAT) | Satisfaction with the chat, usually from post-interaction surveys | 4 out of 5 or higher |
| Deflection rate | Share of inquiries handled successfully with no human intervention | Typically 70–80 percent |
| Average handle time (AHT) | Mean time for the chatbot to resolve an inquiry | Generally below the figure for human agents |

The last two tiles carry a caption about complexity. The right deflection goal depends on how complex the inquiries are, and AHT varies widely with the complexity of the issues, so the AHT tile plots the human agents' time beside the chatbot's.

**Lower panel.** Content generation effectiveness occupies the first position. It asks whether Claude judged correctly when to generate informational content and how relevant that content was. For this product the content is the insurance quote, so reviewers record whether Claude identified the moment for a quote and whether the quote was accurate. The target is 100 percent, because a quote is vital information for a successful customer interaction.